**API surface drift watchpoints for Zoom Scribe**

The Scribe skill of the partner-built Zoom plugin for Claude (anthropics/knowledge-work-plugins) keeps a list titled "API Surface Drift Watchpoints," naming the parts of the Zoom Scribe API to watch for changes. Scribe is Zoom's file/storage transcription service. The list has five entries:

- storage providers beyond `S3`
- request field names in `config`
- webhook signature header conventions
- response summary/file schemas
- language / output-format support